**Mapping a Claude citation back to the third item of your list**

Suppose a Claude API request sent five text blocks as a custom content document and the answer cites only the third. Counting begins at zero, so the range starts at 2, and because the end is exclusive, it ends at 3. The quoted passage comes back too, in `cited_text`, without adding to output tokens. Citations that use block positions this way, instead of characters or pages, have the type `content_block_location`.

```json
{
  "type": "content_block_location",
  "cited_text": "The exact text being cited",
  "document_index": 0,
  "document_title": "Document Title",
  "start_block_index": 2,
  "end_block_index": 3
}
```